**Q: I added `Bash(git push *)` to my subagent's `disallowedTools` to stop pushes, and now it can't run any shell command. Why?**

In Claude Code, a `disallowedTools` entry with a specifier, such as `Bash(git push *)`, still removes the whole tool from the subagent. The specifier doesn't narrow the removal, so Bash is gone entirely.

To keep Bash and block only specific commands, take the entry out of `disallowedTools` and add a Bash deny rule such as `Bash(git push *)` to `permissions.deny` in your settings. Two details affect the result. The rule applies to the main conversation as well as to subagents, so it isn't scoped to that one subagent. It also matches the command text Claude writes.